Six members of a book club created Claude accounts through an invitation link from their organizer, a retired teacher in Edinburgh on the Free plan. Four of them asked Claude a question that evening, and two never typed anything. The organizer expected six chances at the prize in the Claude 4 Invite Contest, the referral sweepstakes for four months of the Max plan, but she had earned four. The contest gave one entry for each new user who met two conditions: signing up for Claude through the participant's referral link and sending at least one message to Claude. Each sign-up also had to be unique. To turn the two quiet accounts into entries, she needed those friends to send Claude a message while the contest was running.